Ines is about to share her video-transcoding skill publicly. She wants readers to see the terms it is shared under and to know that it needs a particular program installed, and so far both notes are buried in the instructions.

Two `SKILL.md` frontmatter fields from the Agent Skills spec, the open standard that Claude Code skills follow, hold this information. `license` names the license covering the skill. `compatibility` states environment requirements, such as intended products or system prerequisites, as a string of up to 500 characters.

```yaml
---
name: transcode-video
description: Convert video files between formats
license: MIT
compatibility: Requires ffmpeg to be installed
---
```

Claude Code accepts both fields but doesn't act on them, so listing a prerequisite there doesn't make it check for one. Both are also allowed in claude.ai skill uploads and the Skills API.